No script is needed for what a theater company's sole web developer has been asked to produce: a file of recent events in the claude.ai organization, to skim once in a spreadsheet before a staff meeting.

The audit log export does this. An owner or primary owner opens **Organization settings** in claude.ai, goes to the **Data and privacy** page, and downloads a CSV of organization events. If the developer holds neither role, someone who does has to run the download.

This export is a separate feature from the Compliance API, and it has three limits. The lookback window is capped, so it reaches only so far into the past. CSV download is the only form of access. It also gives no access to chat, file, or project content. For ongoing programmatic use, the Compliance API is the one to standardize on.